Scite, as described in its Claude marketplace listing, backs each response with real scientific sources. The listing says these responses come with citations that show how other researchers have treated the studies in question. It names three kinds of treatment that the citations reveal: a study may have been supported, disputed, or contextualized by other researchers.